**Sample output of `print_nutrition_info` (Claude Cookbook, Python)**

`print_nutrition_info`, the custom tool in the Claude Cookbook recipe "Using vision with tools", was called for the sample nutrition label image with five integer values. The recipe, which sets its model to `claude-opus-5-5`, prints the tool name and then the `input` of the `tool_use` block directly as the structured result:

```
=======Claude Wants To Call The print_nutrition_info Tool=======
{'calories': 200, 'total_fat': 15, 'cholesterol': 30, 'total_carbs': 30, 'protein': 5}
```

By the tool's schema, these are per-serving amounts, with fat, carbohydrates and protein in grams and cholesterol in milligrams.